**My Claude Managed Agents session on Amazon Bedrock stopped because of its budget. Once I raise the limit, do I need to send a message or something to get it going again?**

No extra step is required. Changing `budget`, the session's enforced spend ceiling, through the beta Update Session endpoint (`POST /anthropic/v1/sessions/{session_id}`) restarts the work that the budget had stopped. The client doesn't have to send any new event. Plan for that before you make the call, since the update itself sets the work going again. If you replace the budget with an object, its `max_list_cost` must be higher than the session's consumed list cost, or the request fails with a 400 error. The budget remains changeable until the session is terminated.